**`events/stream` on Streamable HTTP and stdio**

`events/stream`, the push method of the MCP Events extension (SEP-3415, Final, created 2026-10-05), works differently on each transport. On Streamable HTTP it is a POST that returns an SSE response stream. The client cancels by aborting the request stream (TCP close on HTTP/1.1, `RST_STREAM` on HTTP/2), and no explicit cancellation message is needed. On stdio the request is written to stdin and events arrive as JSON-RPC notifications on stdout. The client cancels there by sending `notifications/cancelled` with the request's `id`.